A remote-training product shows learners what Claude is about to do on a demo desktop. Its developer wrote a tolerant parser for half-finished JSON, expecting the arguments to trickle in piece by piece, and added the `fine-grained-tool-streaming-2025-05-14` beta header to get them sooner. The Claude API answers with an `invalid_request_error`.

That header isn't supported with client toolsets, which are `computer_toolset_20260801` for computer use and `browser_toolset_20260801` for browser use. He needs to remove it from any request that declares either one.

Streaming itself still works. For each member tool that Claude calls, the `input` arrives as one complete `input_json_delta`. The tolerant parser is unnecessary for these calls: his code can parse that single delta as finished JSON and show the whole action to the learner at once.